A greeting-card generator keeps its own usage dashboard, which multiplies every call by the rates of the model named in the request, Claude Opus 5.5. After backup retries were switched on for declined prompts, the dashboard's total stopped matching the bill.

The retries come from client-side fallback, beta SDK middleware for the Messages API that sends a refused request on to the next model in a list. Each retry is a separate request and is charged at the fallback model's prices, not at those of the model first requested. In some cases the refusal is billed too.

```python
from anthropic import Anthropic, BetaRefusalFallbackMiddleware

client = Anthropic(
    middleware=[BetaRefusalFallbackMiddleware([{"model": "claude-opus-4-8"}])],
)
response = client.beta.messages.create(
    model="claude-opus-5-5",
    max_tokens=1024,
    messages=[{"role": "user", "content": "Write a retirement card."}],
)
print("Served by", response.model)
```

In this Python SDK example, `response.model` names the model that answered, which tells the dashboard whose rates apply.